Someone on a usage-based Claude Enterprise seat may want to know how much they've spent this month, whether a monthly limit applies to them, and when it resets. They might also want to see how their requests split across products and models this month, or sign out of another browser or app. All of this is on Settings > Usage in Claude on the web or Claude Desktop, though the product and model split is hidden when the organization switches its Member analytics toggle off.